# Worked example: one attendee in "Ship Your First Managed Agent"

This walkthrough follows an attendee through Anthropic's "Ship Your First Managed Agent" workshop, an Apache 2.0 sample in the anthropics/cwc-workshops repository.

**Install.** She runs `pip install -r requirements.txt` and gets the pinned versions the workshop was tested with: `anthropic==0.116.0` and `streamlit==1.46.1`.

**First run.** Her room shares one API key, as workshop rooms usually do, so the app assigns her a handle, `ada-4f2c`, and saves it in `.sre-state.json`. Setting `SRE_HANDLE` in `.env` would have let her choose one. Each agent, environment, skill and memory store she creates has the handle in its name, plus a tag wherever the API accepts metadata.

**Building.** Claude Code reads `CLAUDE.md` and fills in the stubs in `agent.py`. A neighbour using a different coding agent gets the same instructions from `AGENTS.md`. Each part is verified by `check.py`, a headless check against the live API, and `solutions/agent.py` holds the reference implementation. Along the way she meets the four core Claude Managed Agents resources: agents, environments, sessions and events.

**Changing the report.** The `skills/` folder contains `incident-triage-runbook` and `postmortem-report`. With the agent already producing a postmortem PDF in Part 4, she tries the optional Claude Code prompt:

```
make the postmortem open with a one-page exec summary
```

An edit to the skill's folder publishes a new version of that skill. To test the change she starts a new session and asks for the PDF again. She edits no layout code, since the agent rewrites its own.